Every place where a pest-control scheduling app calls Claude has the same pasted block: see whether the request was declined, swap the model name, send it again. There are now eleven copies, and two have drifted apart.

Client-side fallback, a beta feature of the Claude SDKs, replaces those blocks. It is SDK middleware, meaning code that runs around each request. The developer gives it a list of backup models and sets it once on the client. When a request is refused, the SDK retries it on the next model in that list, so technicians get an answer and the app carries no retry code. In Python:

```python
from anthropic import Anthropic, BetaRefusalFallbackMiddleware

client = Anthropic(
    middleware=[BetaRefusalFallbackMiddleware([{"model": "claude-opus-4-8"}])],
)
```

The middleware handles calls to the SDK's beta Messages methods, such as `client.beta.messages.create`.